**No tool was called, yet the batched request failed**

A request can end as `errored` even when its conversation contains only a user message and no tool result at all. Look at `tools`: declaring the wait tool is enough to cause this in a batch on the Claude API. A `tool_result` block that carries `status`, such as `"running"`, has the same effect. Both elements belong to async tools, the Messages API feature for tool calls that report later, and that feature isn't available with batch processing.